When a cheaper model fails a job on the Claude API, its tokens are still billed, and so is the retry. Averaging spend per request hides that, since each request can look inexpensive on its own. A developer computing a baseline from application logs therefore groups the logged `usage` objects (each call's token counts) by the task they served and totals each group. The task, not the individual request, is the unit of the rollup.